**Server-side fallback can change the model mid-stream**

Server-side fallback on the Claude API lets another model take over a refused request, with the switch made on the server. When the response is streamed, that takeover can come partway through the stream. As a result, the model named in the original request is not necessarily the model that answered. An application using server-side fallback with streaming can mark the point where the other model takes over and can find out which model gave the answer, so it does not need to assume it was the one first requested.